**`data` and `next_page` in the List Project Tag Keys response**

`data` and `next_page` are the two fields in a response from List Project Tag Keys (`GET /v1/organizations/apps/project_tag_keys`) in the Claude Admin API. `data` is an array of `BetaProjectTagKey` objects, the tag keys on the current page, ordered newest first. `next_page` is an opaque cursor string for the following page, passed back as the `page` query parameter. It is `null` when no more results remain. The endpoint is in beta for eligible Claude Enterprise organizations.